Knowing what is cleared to use before a download is the goal of a feature titled "Review licensing before you commit." It puts the usage rights and restrictions of any image or video into the Claude conversation itself, where the user can read them first. The feature and its description come from the Claude marketplace listing for the Getty Images MCP server.